`content_block_start` is the event in a Claude API message stream that announces a new content block. Its `event.content_block.type` field names the kind of block, for example `thinking` (Claude's reasoning), `redacted_thinking` or `text` (the final answer). In the Claude Cookbook's Python streaming example for extended thinking on Claude Sonnet 5.5, the handler saves this value in `current_block_type` and reads it again when the matching `content_block_stop` arrives. Here `stream` is the object opened by `client.messages.stream(...)`.

```python
current_block_type = None
for event in stream:
    if event.type == "content_block_start":
        current_block_type = event.content_block.type
        print(f"\n--- Starting {current_block_type} block ---")
```